## `mimeType` in a file argument from Claude

`mimeType` is the file argument field that reports the type of a file Claude is uploading to an MCP tool through the experimental `io.modelcontextprotocol/files` extension. Claude takes the value from the file's name or its first bytes. For a type that it doesn't know, it sends `application/octet-stream`. An upload has two calls, with the bytes transferred between them. On the first, the server should accept `application/octet-stream`, and also `text/plain` if it takes text files such as JSON. On the second, it should check the bytes.